`acceptEdits` mode in Claude Code began, in version 2.1.160, to prompt before writing build-tool config files that grant code execution. The changelog names these examples and marks the list as not exhaustive:

```
.npmrc
.yarnrc*
bunfig.toml
.bazelrc
.pre-commit-config.yaml
.devcontainer/
```

A write to one of these files in that mode now asks the user first.